"Book room 612 for 10 a.m. tomorrow," a staff member tells Claude, and no booking is made. Wen, who maintains the company's MCP server (the program that provides Claude's room tools), finds what Claude received after passing 612 as the room ID:

```plaintext
Error executing tool book_room
```

That bare line fits several causes: a wrong ID, a room that is already booked, or a booking API that is down. Each needs a different next step, and Claude can only guess which one applies. Wen makes the tool name the problem and the next step:

```plaintext
Error executing tool book_room: No room has the ID 612. Call find_available_rooms to look up the room's ID.
```

This gives Claude a way to recover. It can call `find_available_rooms`, learn that "Room 612" is only the name on the door and the ID is 17, then call `book_room` again with 17.